**Can I make Claude Fable 5.2 ignore stale thinking blocks instead of throwing 400s? We edit earlier turns somewhere and haven't found where.**

Temporarily, yes. Those errors come from the prefix check, which fails when `system`, `tools` or earlier messages changed before a thinking block you send back. `prefix_mismatch_behavior` controls the outcome. Set it to `"drop_block"` and send the `thinking-binding-controls-2026-08-01` beta header, and the affected blocks are dropped so the request continues without that reasoning.

Use this only as a stopgap while you fix the edit, since dropping blocks can raise output tokens. The default, `"error"`, is the setting to keep in production when a mismatch can only mean a bug in your code.